The IAPP Daily Dashboard (`https://iapp.org/rss/daily-dashboard/`) appears in the reg-feed-watcher source catalog, part of Anthropic's claude-for-legal regulatory-legal plugin, as a curated RSS feed of global privacy and AI governance news. It needs no authentication, though some items are paywalled, and the catalog calls it "Highest signal-to-noise for privacy teams." Listed beside it is the Future of Privacy Forum's WordPress RSS feed (`https://fpf.org/feed/`), which carries privacy commentary, state law trackers and reports. Both are secondary sources, to be treated as leads and not as authority.